The Delete Session example for Google Cloud (Anthropic managed) authenticates with the header `Authorization: Bearer $(gcloud auth application-default print-access-token)`, so the shell inserts an access token printed by `gcloud`. It also sends `anthropic-version: 2026-10-21` and `anthropic-beta: managed-agents-2026-04-01`. Delete Session is the beta Claude API endpoint that permanently deletes a Managed Agents session.

```bash
curl https://claude.googleapis.com/v1/projects/$ANTHROPIC_GOOGLE_CLOUD_PROJECT/locations/global/workspaces/$ANTHROPIC_GOOGLE_CLOUD_WORKSPACE_ID/invoke/v1/sessions/$SESSION_ID \
    -X DELETE \
    -H 'anthropic-version: 2026-10-21' \
    -H 'anthropic-beta: managed-agents-2026-04-01' \
    -H "Authorization: Bearer $(gcloud auth application-default print-access-token)"
```